Diego leads a small mobile team that works in VS Code, and he wanted to know how much of Claude Code's plugin and session handling had reached the editor before recommending it to colleagues.

Four Claude Code releases brought VS Code additions in these areas. Version 2.1.10 added an install count display to plugin listings and a trust warning when installing plugins. Version 2.1.14 added a `/usage` command that displays current plan usage. Version 2.1.16 added native plugin management support, and it let OAuth users browse and resume remote Claude sessions from the Sessions dialog; that ability was specified for OAuth users. Version 2.1.19 enabled session forking and rewind functionality for all users. With 2.1.19, then, Diego's team had plugin management, a usage check, and forking and rewind in VS Code.